An office manager tells Oleg that a button in her email chat answered "Action instance not found". Oleg searches the day's execution log and finds no trace of the click.

The gap follows from the code. Oleg's server uses the TypeScript `ActionsManager` class from the Actions Specification (v2) of the email-agent demo in the anthropics/claude-agent-sdk-demos repository. Its `executeAction()` method makes two lookups first: the action instance (the agent's pre-filled operation), then its template (the pattern that holds the handler). Each failed lookup returns immediately:

```typescript
// unknown instance
{ success: false, message: "Action instance not found" }

// missing template
{ success: false, message: `Template "${instance.templateId}" not found` }
```

Both returns happen before the logging step, so neither is written to the execution log in `agent/custom_scripts/.logs/actions`. To see these failures, Oleg has to inspect the result that `executeAction()` returns to his calling code.